"You can't individualize it" was the verdict of a 30-year teacher on the lecture-based classroom, a model in place for more than a century whose difficulty, he said, is reaching each student where they are. The speaker was Jeff Rubin, Senior Vice President and Chief Digital Officer at Syracuse University. In bringing Claude to that campus, Anthropic's case study says, Syracuse had to persuade faculty that AI had a place in teaching and, separately, to ready decades of institutional information for Claude to use.